**Q: I've already been using Claude Desktop on my new computer for a week. Will importing the zip from my old one wipe what I've done?**

No. Importing a Claude Desktop export zip file in Claude for Government adds to the data on the new computer and replaces nothing. If a skill, plugin, local MCP server, or memory note with the same name is already there, it stays as it is.

You may be thinking of the other way to move. When an organization doesn't allow export and import, an IT administrator copies your data instead, and that copy does replace any Claude Desktop data already on the new computer. The zip file import doesn't work that way.